**What does one member entry look like when the Claude API lists service accounts in a workspace?**

An example entry in the `data` array of a 200 response from the beta endpoint `GET /v1/organizations/workspaces/{workspace_id}/service_accounts` (List Service Account Workspace Members) looks like this:

```json
{
  "created_by_actor_id": "created_by_actor_id",
  "implicit": true,
  "service_account_id": "service_account_id",
  "type": "service_account_workspace_member",
  "workspace_id": "workspace_id",
  "workspace_role": "workspace_admin"
}
```

It shows six fields: `created_by_actor_id`, the boolean `implicit`, `service_account_id`, `type` with the value `"service_account_workspace_member"`, `workspace_id` and `workspace_role`. The ID values in this example are placeholders. Calling the endpoint requires an OAuth access token with the `org:admin` scope, and Admin API keys are not accepted.